**How to test a Claude model, following methods customers described**

Testimonials on Anthropic's Claude Platform page show several ways that customers evaluated Claude before adopting a model. The steps below are drawn from those accounts, and the results are the customers' own reports.

1. **Run providers side by side on business metrics.** One customer said, "The decision to choose Claude was entirely data-driven." It tested multiple model providers side by side and found that Claude consistently delivered the best results for case resolution rates and customer satisfaction scores. This testimonial names no model version.

2. **Use real cases and compare with what is in production.** Another customer gave Claude Sonnet 5.5 hundreds of real support use cases, spanning replies and escalation requests. Measured against the Claude models it used in production, Sonnet 5.5 made fewer wrong decisions and resolved tickets faster. The customer put the processing gain at 20%.

3. **Set review tasks with a demanding quality bar.** In early testing, Epic put Claude Sonnet 5.5 through a system design audit and a data-flow review. Epic said the model held up on both and met the quality bar expected of a higher-tier model.

4. **Judge writing blind.** In a blind test, the judge does not know which model produced which output. The speaker in a testimonial about Canva Code ran such tests between Claude Fable 5.1 and Fable 5 and preferred the writing and output of Fable 5.1. This speaker named writing as the model's standout quality, saying that it was more understandable, more meaningful, and followed the customer's writing guidance better.